**Q: Bot JID shows up fine in Zoom Marketplace, yet my chatbot's messages never send. Why?**

When the Bot JID (the chatbot's address) exists but messages don't send, the Zoom plugin's Team Chat troubleshooting guide in Anthropic's knowledge-work-plugins repository points to a wrong Bot JID format or an environment mismatch. It lists three checks. Verify that the Bot JID has the form `<id>@xmpp.zoom.us`, as in the guide's example `v1abc123xyz@xmpp.zoom.us`. Use the Development Bot JID when you are testing. Finally, check that the Account ID matches the account the bot belongs to.